**Questions and answers: getting started with Claude for Small Business**

**What is Claude for Small Business?**
It is a set of connectors and ready-to-run workflows from Anthropic, launched in May, that places Claude inside the tools owners depend on.

**How widely had it been installed?**
Anthropic reported more than 900,000 installs when it announced a release of new workflows and integrations.

**Where does it run?**
It runs in Claude Cowork. Cowork is the desktop app in which Claude works directly with a user's files and connected tools.

**What does an owner do first?**
The owner installs the plugin and then either asks Claude to "help me get set up" or runs `/smb-onboard`. Connecting the tools already in use and picking a task come next.

**What help did Anthropic announce for owners who want guidance?**
It announced three kinds alongside the new release:

- *Tour workshops.* The Claude SMB Tour was to return in the fall with free workshops in 10 US cities.
- *Community workshops.* Over 750 workshops were to be run by more than 150 organizations in their own communities. Anthropic had trained these organizations as Approved Claude SMB Trainers.
- *Partner webinars.* Fourteen integration partners were hosting free webinars.

**Which option covers a specific connector?**
The partner webinars do, since the partners host them about their own connectors.